**Q: My Claude Agent SDK agent runs fine on my laptop. If I start on Docker and later move to Kubernetes, am I signing up for a rewrite?**

No. The Claude Cookbook notebook "Hosting your agent", published May 22, 2026, takes one Python research agent built with the Claude Agent SDK and deploys it through three tiers: Docker, Modal (a managed serverless host) and Kubernetes. Across all three, the agent code, the container image and the HTTP interface are identical. What differs is the operational machinery around the container, such as what starts it and what routes requests to it. The condition is that the agent is containerized behind a stable interface first. After that, picking a host is a deployment decision rather than a rewrite.